A developer on a sports-highlights app watches his local test server's log stay empty. `ANTHROPIC_BASE_URL` points at that server, and the requests stopped arriving once he added `--profile other-ws` to his commands.

With the latest version of the `ant` CLI, passing `--profile` (which selects a named, stored sign-in) makes API requests ignore `ANTHROPIC_BASE_URL`, unless a key or token is piped to the command. The destination is chosen in this order:

1. `--base-url`, if it is passed.
2. The profile's `base_url`.
3. `https://api.anthropic.com`, if the profile has none.

His profile had no `base_url`, so his requests went to `https://api.anthropic.com`. He can name the host on the command or save it in the profile, since `base_url` is a writable key for `ant profile set`:

```bash
ant --profile other-ws models list --base-url http://localhost:8080

ant profile set base_url http://localhost:8080 --profile other-ws
```